**I want to give one RBAC group its own Claude Code managed settings. I tried `.create()` and then `.update()` on `rbac_groups()` in Rust, and neither method exists. What am I missing?**

The write method has a different name. In the Anthropic Rust SDK, the beta resource `client.beta().organization().claude_code().managed_settings().rbac_groups()` writes a group's settings with `set(RbacGroupSetParams)`, and it has no `create` or `update`.

`set` sends `POST /v1/organizations/claude_code/managed_settings/rbac_groups/{rbac_group_id}`, with the group identified in the path. To read the settings back, call `retrieve(RbacGroupRetrieveParams)`, which sends `GET` to that same path. Both methods return `BetaClaudeCodeRbacGroupManagedSettings` when awaited.